Once a vault holds the credentials for an agent's MCP servers, a Claude Managed Agents session receives them by naming that vault when it is created. A Go program lists the vault's ID in the same `client.Beta.Sessions.New` call that names the agent and the environment:

```go
session, err := client.Beta.Sessions.New(ctx, anthropic.BetaSessionNewParams{
    Agent: anthropic.BetaSessionNewParamsAgentUnion{
        OfBetaManagedAgentsAgent: &anthropic.BetaManagedAgentsAgentParams{
            ID:      agent.ID,
            Version: anthropic.Int(agent.Version),
        },
    },
    EnvironmentID: environment.ID,
    VaultIDs:      []string{vault.ID},
})
```

Credentials spread over multiple vaults are handled by adding more IDs, since the field, `VaultIDs`, is a slice.